A small brewery's developer set up an agent in early March to analyze fermentation logs. It installed some tools and left working data in its environment. In May she wants to pick up where it left off and wonders whether that working state still exists.

Claude Managed Agents (beta) keeps sandbox state for 30 days after the sandbox is created. The count starts at creation, so a sandbox from early March is past its retention period by May. Session history follows a different rule and stays until the session is deleted, which means she can still read what the agent did. For future projects, anything needed beyond 30 days should be saved elsewhere within that window.

With a self-hosted sandbox, copies of tool inputs and outputs sit on the brewery's own infrastructure. Those copies are hers to retain or delete.